# Worked example: 1,000 test-checked coding tasks on Claude Opus 5.5

Suppose an agent on the Claude API must complete 1,000 coding tasks, each with tests. Because tests reveal failure, the cheapest approach is to start at a low effort level (effort controls how much the model thinks, calls tools and verifies) and spend higher effort only on failures. In this Python sketch, `run_agent` and `tests_pass` are your own functions:

```python
def solve(task):
    result = run_agent(task, effort="low")
    if tests_pass(task, result):
        return result
    return run_agent(task, effort="high")
```

For an estimate, assume your tasks behave like the SWE-bench Pro subset that Anthropic measured with Claude Opus 5.5, where 13% of tasks failed at `low`:

- Starting at `low` and re-running failures at `high` costs about $0.17 USD per task, or about $170, with about 97% solved and roughly 130 re-runs.
- Starting at `medium` costs about $0.24 per task, or about $240, also with about 97% solved.
- Running all tasks at `high` costs $0.29 per task, or $290, with 95.3% solved.

The first two totals already count the failed cheap attempts.

Check two things before relying on this. `tests_pass` must reject bad work, because anything it wrongly accepts never gets a second run. Those 130 or so tasks also take two runs' worth of wall-clock time, so latency on failures is the price of the saving.

Attempts cut off by `max_tokens`, the cap on one response's length, are a different case. Retrying those rarely helps: most fail again under the same cap, and under a higher cap the wasted attempt is still on the bill.